**Which Java class holds a beta Skill, and which holds a container's reference to one**

Creating, retrieving and listing beta Skills in the Anthropic Java SDK used to yield three separate types: `SkillCreateResponse`, `SkillRetrieveResponse` and `SkillListResponse`. On 2026-08-27, release 2.59.0 replaced all three with one Skill object, `com.anthropic.models.beta.skills.BetaSkill`. That short name had belonged to the beta Messages class `com.anthropic.models.beta.messages.BetaSkill`, the container skill reference exposing `skillId()`, `type()` and `version()`. The release renamed the Messages class to `BetaContainerSkill`.

```java
// reference is a BetaContainerSkill
reference.skillId();
reference.type();
reference.version();
```